Timing explains why one Secret can't be delivered through Argo CD manifests for a Claude Enterprise MCP tunnel. The stack's setup component starts ahead of the moment when Argo CD applies those manifests, so the setup token's Secret, `tunnel-setup`, is kept out of them. Pruning explains a second exclusion. On installs using the "Your own CA" option, a prune could delete the Secret holding your certificate authority's files, so `tunnel-ca` is left out too.